**Can't find the web search toggle. How do I turn it on?**

You don't need to turn anything on. The new Claude experience, where Claude Cowork and chat are merged into one conversation with no mode to choose, has no web search toggle. Claude searches the web when a search helps with your request.

So if you ask Claude to compare project management tools for small teams, it can search as part of the work without a switch being set first. This applies to accounts that have the merged experience: Pro, Max, and Ultra plans as the staged rollout reaches them, and Team and Enterprise plans where Chat and Cowork unified is turned on.